Two MD5 hashes, in different encodings, can accompany a file that the assistant generated via tool use in the Claude Compliance API. Downloading from `GET /v1/compliance/apps/chats/generated-files/{claude_gen_file_id}/content` brings a hash calculated over the exact bytes served, base64-encoded per RFC 1864, in the `Content-MD5` header. The file's metadata separately gives a lowercase hex hash of the stored file, or null if no stored hash is available, in the `md5` field of `GeneratedFileRetrieveResponse`.